Sofia returns from leave, opens the Claude developer portal for her language-learning connector, and finds a card with a new name and a number far below the one she used to report. She fears users have left.

The card is **Used a tool**, a renamed beta metric for servers in the Claude directory. It counts distinct Claude accounts that made at least one tool call (`tools/call`) to the server in the last 30 days. Accounts that only attempted to connect, or that connected and browsed the tools without calling one, aren't counted. Because it includes only accounts that actually used tools, it's usually much smaller than the number the old card showed. Sofia shouldn't compare the two figures directly or treat the gap between them as lost users.